Closing the laptop, losing the network, or quitting Claude Desktop doesn't have to end a Claude Code task that runs on another machine. A restart of that remote machine does stop it, as does a machine that kills your processes once the SSH connection closes. Archiving or deleting the session while Desktop is connected stops the task too. This behavior belongs to Claude Desktop's SSH sessions.